A site reliability engineer named Callum wrote a shell alias in the summer of 2025. It pipes the output of another command into `claude`, and then he carries on chatting in the session that opens. He is about to share the alias with his whole on-call rotation.

He should hold off, because Claude Code 1.0.113, released on September 13, 2025, deprecated piped input in interactive mode. Interactive mode is the back-and-forth session in the terminal, and piped input is text sent to the program from another command through a shell pipe. His alias combines exactly those two things.

The deprecation was stated for interactive mode specifically. Callum can run `claude --version` to see whether his team is on 1.0.113 or later and avoid building shared habits on the deprecated pattern.